**Q: We send Cowork monitoring events to our OpenTelemetry collector. What should I look for there after the HIPAA configuration is applied?**

Look for what is absent. On one managed computer, run a Cowork task in Claude Desktop, then inspect the events that your collector receives. Confirm that they contain none of these three things:

- Prompt text
- Model responses
- Tool inputs

Do this after the Primary Owner has applied the HIPAA configuration (the unified one on Claude Enterprise plans, or the earlier one for local sessions), an Owner has confirmed that Cowork is on, and you have restarted Claude Desktop and seen the **HIPAA configured** label in the account menu. It is the last step in confirming the configuration for Cowork (local mode), and it applies only to organizations that use Cowork monitoring.